Painting classes showed up when a Syracuse University student typed "AI" into the keyword-based class search, since the word contains the letters A-I. Jeff Rubin used that example to call the search broken, adding that a student could not say, "I've taken these classes, and I have this internship, what's next?" What he wanted was tailored information in place of bare course numbers, so that students choose classes matching their intended careers. He said the Claude-powered system Clementine helps ensure this.